Combining terms in a Slack query takes nothing more than spaces, because a space works as an implicit AND: `project X deadline` joins its terms with no operator. Excluding a term is done with `-`, as in `-word`. Typing `AND`, `OR` or `NOT` will not help, since those Boolean operators are unsupported, and wrapping terms in `()` to group them fails as well. Both warnings come from the slack-search skill in the Slack plugin of anthropics/knowledge-work-plugins.